A solo attorney has heard that other lawyers share add-on skills for Claude, and she would like to try a few. Her hesitation is practical: she does not know where to find them, how to judge them, or what she would be letting onto her setup.

Legal Builder Hub, a plugin in the Claude marketplace, is built for that sequence. It finds community legal skills, evaluates them, and installs them. Between finding a skill and having it installed sits a security review gate, which applies before anything lands in her environment. To get the plugin, she opens its listing at claude.com/marketplace/plugins/legal-builder-hub and selects "Add to Claude".